Say Claude summarized a sublease agreement and dropped a critical detail, and a lawyer then wrote a fixed version. The agreement itself and the lawyer's corrected summary belong together as training material, since the pair teaches Claude the desired behavior. Compiling such problem cases, each original document next to its correction, is the "curate a dataset" step of fine-tuning Claude for legal summarization. Amazon Bedrock is currently the sole route to fine-tuning.